**Q: Can a slash command look at the project first and only ask questions that fit it?**

It can. The interactive-commands reference in the plugin-dev plugin's command-development skill describes this as Dynamic Options Based on Context. The example Claude Code command detects the current state by running scripts with the slash command syntax for bash execution, an exclamation mark followed by a backticked command:

```markdown
---
description: Context-aware questions
allowed-tools: AskUserQuestion, Bash, Read
---

Check existing configuration:
- Current language: !`detect-language.sh`
- Existing frameworks: !`detect-frameworks.sh`
- Available tools: !`check-tools.sh`
```

The script names are the example's own. Once the language is known, the command calls AskUserQuestion, the tool that asks the user to choose among options, with questions relevant to that language, so the prompts adapt to the project context.